Claude's effort parameter (`output_config.effort` on the Claude API, for models that have it) controls how deeply the model thinks and uses tools, and on long-horizon coding it carries a real tradeoff. Anthropic's published runs showed each step down losing a few points of pass rate, in single digits, while cost per task dropped substantially. At the top of the range, the highest settings returned little improvement for a large multiple of the cost. The curve differs by workload and by model, so these findings indicate direction only.